**Briefing for Team and Enterprise admins: Claude's "Install as app"**

*What it is.* "Install as app" lets people install Claude artifacts as Mac and Windows desktop apps. Anthropic announced on November 24, 2026 that it was rolling out in beta on all plans.

*Who is excluded.* HIPAA-ready organizations and hybrid deployments can't use the feature.

*Defaults by plan.* On Team, the feature is on by default and full access is off. On Enterprise, the feature stays off until an owner turns it on.

*What admins control.* Installed apps can send notifications or add items to the menu bar or system tray, and each user picks permissions for each app. Above those individual choices, Team and Enterprise admins can turn app permissions and full access on or off for the organization.

*What full access means.* "Full computer access" is the level at which an app can ask to run programs and to read, change, or delete a person's files without asking each time. On Team and Enterprise, a person can grant it to apps they made and to apps made by people in their organization, and to no others. Anthropic does not review apps before installation, so its advice is to give full access only to trusted apps.

*Usage and maintenance.* Every installed app can use Claude and the user's connectors, and the requests it makes to Claude count toward the plan's usage limits. Editing the underlying artifact updates the app automatically. Anthropic says these traits simplify building and maintaining apps for both knowledge workers and developers.